**Human confirmation: placement and scope in browser use**

Human confirmation, in the Claude API's browser use tool (`browser_toolset_20260801`), is a person's approval of an action before it runs. It should cover consequential actions and anything requiring affirmative consent: purchasing, modifying accounts, messaging, and accepting terms. Put the check in your executor, the code that performs Claude's calls, and evaluate it ahead of each call. One turn from Claude can carry several calls, which is why the check can't be made only once for the turn.